**Getting an email when spending hits a threshold**

*Hey all, our finance lead wants a heads-up when a workspace's Claude API spending reaches a certain amount. Must I build a poller for that, or is something built in?*

It's built in, on one condition: Anthropic has to bill your organization directly. If that describes you, open the Spend limits page of the Claude Console (`platform.claude.com/spending/spend-limits`) and select the workspace from the dropdown under **Workspace limits**. Beside **Email notifications**, click **Add notification** or **Edit**. You choose the amount, and the email alert is for when spending reaches it.

The same page holds **Monthly spend limit**, the setting that caps a workspace's monthly spending, if you want a ceiling in addition to the alert.